A clinical operations director has five minutes between meetings and wants a quick readout of what was just drafted for her company's new drug trial and what comes next.

At the end of Step 3, Anthropic's clinical-trial-protocol skill, in the anthropics/healthcare repository, tells Claude to display a concise summary. It gives the intervention name, the protocol version and date, the Step 3 completion status, the sections completed and the size of the updated protocol file. It also carries a DRAFT disclaimer. The skill's example output begins:

```
✅ Step 3: Intervention Details - COMPLETED

Intervention: [Name]
Protocol: Version 1.0 Draft (2025-12-03)
```

The summary also names the next steps: reviewing the intervention details, then continuing to the fourth step for assessments and statistics.